**Q: My MCP tool needs two things before it can finish: an answer from the user and a completion from a model. Do I have to ask for them one at a time?**

One exchange can cover both. Under the 2026-07-28 Model Context Protocol specification, the Multi Round-Trip Requests pattern carries a server's requests in an `InputRequests` map, and a single map can hold several requests of different kinds. This one pairs an elicitation under `github_login` with a sampling request under `capital_of_france`:

```json
{
  "github_login": {
    "method": "elicitation/create",
    "params": {
      "mode": "form",
      "message": "Please provide your GitHub username",
      "requestedSchema": {
        "type": "object",
        "properties": { "name": { "type": "string" } },
        "required": ["name"]
      }
    }
  },
  "capital_of_france": {
    "method": "sampling/createMessage",
    "params": {
      "messages": [
        {
          "role": "user",
          "content": { "type": "text", "text": "What is the capital of France?" }
        }
      ],
      "systemPrompt": "You are a helpful assistant.",
      "maxTokens": 100
    }
  }
}
```

The server assigns the keys, and they MUST be unique within the scope of the request.